To time a single Claude API call in his podcast show-notes generator, an engineer has to boot the whole pipeline, upload audio, wait for transcription and then watch a stopwatch. He only wants to know how long that one kind of request takes.

The claude-api skill ships a script for this job, `shared/latency-optimization/latency_probe.py`, called the probe. It times one request shape without running the application, and it belongs to the skill's `latency-optimize` workflow for cutting time per completed task. That workflow's rules apply to the numbers. The current setup and a change are timed in the same run, on the same tasks and from the same client, never against an earlier figure, because latency varies with traffic load and time of day. A difference inside the noise is reported as "can't tell", and nothing billed runs without the user's yes.